**Hi! We built a little price-checking bot on Claude Sonnet 5 with the browser toolset, and we haven't settled on AWS or Azure yet. We might also bump to a later Sonnet. Will either decision box us in?**

Neither choice limits you as far as model support goes. Claude Sonnet 5, Claude Sonnet 5.5, and Claude Sonnet 5.6 each support the browser use tool through the Messages API on three cloud options you'd be weighing: Amazon Bedrock (bedrock-runtime), Claude Platform on AWS, and Microsoft Foundry (hosted on Azure). All nine pairings are listed.

Watch the Bedrock naming, though. Amazon Bedrock has a separate list from Amazon Bedrock (bedrock-runtime), and that one includes Claude Sonnet 5.5 and Claude Sonnet 5 but not Claude Sonnet 5.6.